**How to connect a user's Zoom account with OAuth 2.0**

These steps follow the authentication reference in the Zoom plugin, a partner-built Claude plugin in Anthropic's knowledge-work-plugins repository on GitHub. They apply to apps that act on behalf of users. Values in curly braces are placeholders for the app's own values.

1. The user clicks "Connect with Zoom" in the app.

2. The app redirects the user to Zoom's authorization URL. Its query string sets `response_type` to `code` and passes the client ID and the redirect URI:

```
https://zoom.us/oauth/authorize?response_type=code&client_id={clientId}&redirect_uri={redirectUri}
```

3. The user grants permission.

4. Zoom redirects back to the app with an auth code.

5. The app exchanges that code for an access token by sending a POST to `https://zoom.us/oauth/token`. The body names the `authorization_code` grant type, the code and the redirect URI, and a Basic `Authorization` header holds the Base64 encoding of `clientId:clientSecret`:

```bash
curl -X POST "https://zoom.us/oauth/token" \
  -H "Authorization: Basic {base64(clientId:clientSecret)}" \
  -d "grant_type=authorization_code&code={authCode}&redirect_uri={redirectUri}"
```

6. The app uses the access token to call APIs.

Two placeholders occur in both requests. `redirectUri` is in the authorization URL at step 2 and again in the token body at step 5. The client ID is a query parameter at step 2 and the first half of the encoded header value at step 5, which is the only one of the two requests that includes the client secret.